"Change the sentence about sugar to say brown sugar, and fix the count in the ovens section," a bakery's developer wrote when asking Claude to clean up a production-planning agent's notes. Neither edit showed up.

The request went into the optional `instructions` field (`Instructions` in C# and Go) of a dream, the research-preview Claude Managed Agents job that rebuilds a memory store. The pipeline synthesizes from its inputs and does not edit the store's text, so commands aimed at specific lines generally change nothing.

High-level guidance is what the field is for: a focus area, content to preserve unchanged, or output conventions for the whole store. A focus-style value in the Python SDK looks like this:

```python
instructions="Focus on coding-style preferences; ignore one-off debugging notes."
```

The bakery's version might name recurring production preferences as the focus.